**Q: I saw `CLAUDE_AX_PREPARK_MS` among Claude Code's accessibility options. Is that another startup delay?**

No, it concerns how lines are written during a session. When you set `CLAUDE_AX_PREPARK_MS`, its value is the number of milliseconds that Claude Code holds the terminal cursor at the start of the current line before writing a new or changed line. It applies in screen reader mode, the opt-in plain text interface for tools such as VoiceOver and NVDA, and it requires Claude Code v2.1.233 or later.

The startup delay is a different environment variable, `CLAUDE_AX_STARTUP_QUIET_MS`, which controls the wait between the confirmation line and the first prompt.